A platform administrator keeps a weekly script that hunts for idle agent sandboxes in his cluster and deletes those nobody has touched for a month. He wants to retire it.

The `-retention-days N` flag of `cma-dispatcher`, the process that runs each CMA session in its own Kubernetes sandbox pod, covers this job. The dispatcher's periodic sweep already deletes claims (the objects that hold a session's sandbox) whose session has ended. With the flag set, the sweep also deletes any suspended claim whose `anthropic.com/last-active` annotation is more than N days old. For his one-month rule he passes `-retention-days 30`.

Two limits apply. The age rule touches suspended claims only. A claim whose annotation is missing or cannot be parsed is never treated as old, so this rule leaves it in place however long it has existed.